**The go/no-go decision in Anthropic's grant-rfp-writer skill**

Anthropic's Small Business plugin, published in the GitHub repository anthropics/knowledge-work-plugins, includes a skill called grant-rfp-writer for grant applications and RFP (request for proposals) responses. Its go/no-go reference covers the decision whether to bid at all, and it sets five checks to run before anyone writes a word. They are ordered by how fast each one kills a bid: eligibility, mandatory qualifications, compliance mechanics, capacity to deliver, and fit and odds.

The decision comes first because of what a mistake costs. In the reference's view, the most common and most expensive failure in bid work is writing a response the organization is disqualified from, since the rejection comes back without ever having been scored. It states that "a fast, well-reasoned no is the product" and credits that quick no with making 50 bids a week possible. Filtering is described as the skill and writing as the easy part.

Winning can also be the bad outcome. The fourth check asks whether an award, once won, can actually be delivered, and it looks at staff availability, cash flow through a reimbursement-based award, the reporting burden against admin capacity, and geographic reach. The reference holds that winning undeliverable work is worse than losing it, because a failure damages past performance, the record of earlier work that wins later awards.

A decision not to bid, called a no-bid, is kept rather than discarded. Each one goes into the pipeline with its reason, because solicitations recur, and each is revisited when the reason changes, as when past performance grows, certifications get issued or bonding capacity rises. Reviewed once a year, the no-bid list turns into a target list, which the reference calls the most useful thing the skill produces over time.